**I called `GET /v1/messages/batches/{message_batch_id}` on the Claude API expecting Claude's answers, but all I got was timestamps and counts. Where are my results?**

That endpoint, Retrieve a Message Batch, returns the batch object and not the results. What you received is a `BetaMessageBatch`: a description of the batch with its ID, timestamps, `processing_status` and `request_counts`.

Look in the same response for the `results_url` field, because a request to that URL is how you access the results of a Message Batch. It looks like this:

```json
"results_url": "https://api.anthropic.com/v1/messages/batches/msgbatch_013Zva2CMHLNnXjNJJKqJ2EF/results"
```

So the work takes two steps. Use the retrieve endpoint, which is idempotent, to poll for completion, then make a second request to `results_url` to get the results.